**Q: What does `/matter-intake` ask about?**

The `/matter-intake` skill, part of the litigation-legal plugin in Anthropic's claude-for-legal repository, runs one uniform intake for each new litigation matter. That intake covers ten topics. It opens with identification and the conflicts check, then turns to the source of the matter and risk triage. After those come materiality, outside counsel and internal owners. The last three topics are legal hold, key dates and initial posture. The word "uniform" matters here, because every new matter goes through this same intake, whether it is a contract dispute, an employment matter or an investigation.